**Which Admin API call points a workspace's Sealed Safety Data at my activated EFS bucket? Python, please.**

Update the workspace with `POST /v1/organizations/workspaces/{workspace_id}`. Set `inference_data_privacy.safeguards_storage` to type `external` and pass your bucket's External Storage ID (the ID of Anthropic's record of your bucket). That field corresponds to **Sealed Safety Data storage** in the Claude Console.

```python
client = anthropic.Anthropic()

workspace = client.beta.organization.workspaces.update(
    "wrkspc_01JwQvzr7rXLA5AGx3HKfFUJ",
    inference_data_privacy={
        "safeguards_storage": {
            "type": "external",
            "external_storage_id": "estrg_01SDCCSbTxrXDpWc1phhtcfK",
        },
        "human_review": {"type": "disabled"},
    },
    betas=["efs-2026-10-01"],
)
```

Enterprise Frontier Safeguards (EFS) is in beta, and the call passes `efs-2026-10-01` in `betas`. After a successful request, the bucket's status changes to `active`. The example disables `human_review` too, since EFS needs Anthropic Human Review off. Send one such request per workspace.